Midway through having Claude build a helper for event planning, Ingrid gets a question back: which of her connected tools should it use? She hesitates, worried that a wrong answer will lock her in and force her to start again.

The question is a normal step in **Create with Claude**, the way to make a plugin in claude.ai or the Claude desktop app without writing files. A plugin packages skills, commands, and connectors. After Ingrid describes what the plugin is for, Claude asks follow-up questions, such as which of her connectors the plugin should use. She answers them in the conversation, and she can change any of it later. Claude then includes the connectors she chose in the plugin it assembles.